**I've set up a few MCP servers before. For the Zoom plugin, my understanding is that the server's own tool listing is what to trust, and that an actual call is how to test scopes. Correct?**

Correct on both points. The MCP OAuth setup guide for the Zoom plugin, a partner-built Claude plugin in Anthropic's knowledge-work-plugins repository, says to use `tools/list` as the authority for the live Zoom MCP tool catalog. That advice carries a condition: it applies if your client exposes protocol inspection. To check permissions, the guide suggests running a simple tool such as `recordings_list`, which verifies that the token has the correct MCP scopes.